**Mocking every call to the meeting package**

Dmitri writes automated tests for a real estate agency's mobile app, where agents meet buyers over Zoom. His tests should not open real meetings, so he needs a stand-in for each function that the app can call on the meeting package. He has to know how many there are.

The Zoom plugin's Wrapper API Reference lists six methods for the Zoom Meeting SDK React Native wrapper. The plugin is a partner-built Claude plugin in Anthropic's knowledge-work-plugins repository. The methods are:

```ts
initSDK(config)
isInitialized()
joinMeeting(config)
startMeeting(config)
updateMeetingSetting(config)
cleanup()
```

Four of the six take a `config` argument: `initSDK`, `joinMeeting`, `startMeeting` and `updateMeetingSetting`. The remaining two, `isInitialized` and `cleanup`, take no arguments. With a mock for each of these names, Dmitri covers the methods that the reference documents.